Before choosing a cloud vendor, the two founders of an event-planning app list what they need from Claude. One item is a way to make their venue-scouting agent pace its work and finish cleanly rather than stop mid-search. They ask whether that rules out any vendor.

Task budgets, an advisory token allowance for a full agentic loop, cover that item. They are offered in beta through the Messages API on the Claude API, on Claude Platform on AWS, on Claude Models on Google Cloud (Anthropic managed and Google managed alike), and on Microsoft Foundry, whether hosted on Anthropic or hosted on Azure. The supported models differ by platform, so the founders should check their chosen model. Claude Sonnet 5.6, for example, is listed on every one of them. Requests need the beta header `task-budgets-2026-03-13`.